**From alert triage to dashboards in natural language**

A user may need to triage active alerts, create a detection rule and evaluate it, or review the ingestion status of integrations. The same user may also want to build a dashboard, explore entity types, or query an asset inventory with J1QL, the query type used against JupiterOne's graph. All of these tasks appear in the Claude marketplace listing for one connector, JupiterOne, which handles them through natural language.